Several participants in a usability test told a growth analyst at a fitness app that they gave up during sign-up. Her manager wants numbers before assigning engineers: does real usage show the same trouble, and how large is it?

The Design plugin's `/research-synthesis` skill, in Anthropic's anthropics/knowledge-work-plugins repository, has steps for this that apply when a product analytics connector is connected. The skill names that kind of tool with the placeholder `~~product analytics`. With it connected, Claude is told to validate qualitative findings with usage data and behavioral metrics, and to quantify the impact of identified pain points.

The first instruction tests what participants said against how people behave in the app. The second puts a size on the sign-up problem. The analyst connects her analytics tool, then runs `/research-synthesis` with her usability test notes.